`client.beta.organization.spend_limits.set` is the Python SDK form of `POST /v1/organizations/spend_limits`, the Spend Limits API call for acting on a flagged Claude Enterprise member. It raises the cap of someone close to their limit or adjusts the cap of someone whose spend jumped, and it needs the `write:spend_limits` scope.

```python
spend_limit = client.beta.organization.spend_limits.set(
    scope={"type": "user", "user_id": "user_01AbCdEfGh"}, amount="75000"
)
```

Contacting the member is an alternative in either case. For a member near their limit, approving their pending increase request also works if one exists.